A two-person team making a podcast-transcript search tool has used one shared secret for everything that calls Claude: their laptops, a test job and the deployed service. As the product grows, they wonder whether a pasted secret is the only way to prove who is calling.

Claude Platform offers three credential options for authentication. The first is API keys. The second is interactive OAuth login. The third is Workload Identity Federation, abbreviated WIF.

The team can list each place that calls the Claude API and pick among these three for each. The authentication overview on platform.claude.com covers the options and when to use each one. The WIF reference adds the credential precedence order, the profile configuration file schema and the configuration directory layout.